Medium effort and standard speed are what a new `claude-opus-5-6` agent shows in the Claude Managed Agents beta when the create request names the model and sets neither option. Code that reads the response should expect a nested structure at this point, even though a plain ID was sent. The API expands the value and supplies defaults for omitted fields, so the agent's `model` reads `{"id": "claude-opus-5-6", "effort": {"type": "medium"}, "speed": "standard"}`.